**I asked Claude in a Slack DM to post an update in our company-wide channel, and it said it isn't available in channels shared across our Enterprise Grid. What's going on?**

Claude Tag, Claude's Slack integration, declines when a request needs it to act in a channel shared across more than one workspace in your Enterprise Grid. The refusal appears in whichever conversation you made the request, which is why you saw it in your DM. Claude phrases the refusal in its own words, so the text varies, but it can give this reason: "Claude isn't available in channels shared across your Enterprise Grid".

To get the work done, point the request at a channel that belongs to a single workspace, or move the conversation to one.